**Maintenance exclusion types by GKE version**

A maintenance exclusion on Google Kubernetes Engine (GKE) holds automatic upgrades while you move self-hosted Claude Managed Agents sandboxes from the Agent Sandbox `v1alpha1` API to `v1beta1`. Pick it by cluster version:

| GKE version | Exclusion |
| --- | --- |
| 1.35 | `no_minor_upgrades` |
| 1.36 patch before 1.36.3-gke.1767000 | `no_upgrades` |
| 1.36 patch from 1.36.3-gke.1767000 | `no_minor_upgrades` |
| 1.37 | `no_upgrades` |

GKE caps the length of `no_upgrades`. With either type, complete the move before the exclusion ends.